# Decision guide: how should a Claude Code hook respond?

A Claude Code command hook runs at a lifecycle event and then reports back. Start from the outcome you want.

**You only need to block or stay silent.** Exit codes cover exactly that, with code 2 as the blocking signal on events that can be blocked.

**You need finer control, such as allowing an action or escalating it to the user.** Exit 0 and print a JSON object to stdout. Claude Code reads particular fields from it, including those for decision control.

With JSON, five universal fields are available: `continue`, `stopReason`, `suppressOutput`, `systemMessage`, and `terminalSequence`. No event rejects them, but certain events throw them away or deliver `systemMessage` outside the transcript, so confirm what your event does.

**You want to warn the user.** Set `systemMessage`, which holds a warning shown to the user. In Agent SDK output and in `--output-format stream-json` output, it can arrive as an `SDKInformationalMessage`.

**You want to end the current turn and explain why.** Pair `continue` with `stopReason`:

```json
{ "continue": false, "stopReason": "Build failed, fix errors before continuing" }
```

The user sees the reason, and since it stays in the conversation, Claude sees it too if the conversation continues.

**You want a desktop notification, a window title, or a bell.** Put an allowlisted escape sequence in `terminalSequence` and let Claude Code emit it in an interactive session. Writing to `/dev/tty` from the hook fails, as hooks run with no controlling terminal. Claude Code's own write path avoids races and is usable on Windows, which has no `/dev/tty`.